**Zoom QSS Dashboards endpoints**

"List meeting participants QoS Summary" and "List webinar participants QoS Summary" are the two endpoints under QSS Dashboards in the granular OAuth scopes reference of the Zoom plugin for Claude (anthropics/knowledge-work-plugins). The meeting endpoint uses `dashboard:read:list_meeting_participants_qos:admin` or `dashboard:read:list_meeting_participants_qos:master`. The webinar endpoint uses `dashboard:read:list_webinar_participants_qos:admin` or `dashboard:read:list_webinar_participants_qos:master`. Both scope names begin with `dashboard:read`, even though the product heading is QSS.